Testing her university lab's new LLM gateway, which relays requests to the model provider, Inés runs a one-shot prompt in Claude Code and sees `Not logged in`. She believed she had already set her key.

The gateway log separates three causes:

* **The log is empty.** No credential reached the session and no request left her machine. She should re-run the exports for `ANTHROPIC_BASE_URL` and her credential in the shell that she is testing from.
* **A `401` from the gateway names `x-api-key`.** The gateway expects keys in that header, so she switches from `ANTHROPIC_AUTH_TOKEN` to `ANTHROPIC_API_KEY`.
* **A `401` comes from `api.anthropic.com` or her provider's endpoint.** The thing to fix is the provider credential, the one that the gateway holds and forwards upstream.